Claude Duet content is partly covered by a Claude data export, the downloadable copy of an account's data. For users on the Pro, Max, and Ultra plans, the export contains three kinds of Duet material: chats, working notes, and scheduled tasks. The user's files are left out of the export, even on those plans.